SDK Delegate Callbacks are the return path in the Zoom Video SDK iOS architecture recommended by the Zoom plugin, a partner-built Claude plugin in the anthropics/knowledge-work-plugins repository. The Zoom Video SDK for iOS emits these callbacks, and they flow back into the Session Store / Coordinator, the layer that the SwiftUI or UIKit interface talks to. Because the store also calls the SDK, the callbacks close a loop that runs from store to SDK and back to the store.